After two years of growth, a healthcare scheduling company has buttons named three different ways and components that nobody is sure are finished. Aisha, who maintains the shared library, needs to know where to start cleaning up.

The Design plugin from anthropics/knowledge-work-plugins has a `/design-system` command that audits, documents or extends a design system, covering its components, tokens and patterns. Her problem calls for the audit:

```
/design-system audit
```

This reviews the component library for consistency, completeness and naming conventions, and it produces a report with specific improvement recommendations. Aisha can use it standalone by describing her system, or connect the Figma MCP, the plugin's connector to Figma, so that it can audit the component library there.